**Continuous monitoring routines in Claude Tag**

Continuous monitoring is a type of Claude Tag routine, meaning recurring work that Claude performs without being mentioned each time. Claude watches a channel or a repository for specific changes. When it finds something, it posts an alert or a summary in the channel that the routine belongs to. This lets Claude keep watch over the channels and tools that no one on the team has time to check.